**How many sessions one List Sessions call can request**

One hundred is the largest number of results that a caller can ask for in a single Managed Agents (beta) request to the Claude API's `GET /v1/sessions`. The cap on results is set through the `limit` query parameter, a number whose maximum is 100. Longer lists are read across several requests, by passing the `next_page` cursor from each response as the `page` parameter of the following one.

```
GET /v1/sessions?limit=100
```